**Checking which addresses an organization allows**

An administrator who wants to see programmatically which IP ranges an organization permits, and whether that restriction is switched on, can get both answers from one Claude API request. The request is a `GET` to `/v1/organizations/ip_allowlist`, sent with the beta header `anthropic-beta: admin-ip-allowlist-2026-10-22`, which is mandatory. This works for Claude Enterprise and Claude Console organizations but not for those managed through a cloud provider. The endpoint's name is Get IP Allowlist, and it is in beta.